**How to give a skill to one group in Claude Enterprise**

Suppose a legal team wants a first-pass contract reviewer that runs against its own playbook, and only the legal group should see it. This is a typical use for a skill, a folder of instructions, scripts and resources that Claude loads for a task. The same steps suit a summary formatter in the organization's voice or an incident postmortem in its template.

1. **Turn on the two prerequisites.** In Organization settings, enable Skills and also "Cloud code execution and file creation", which some consoles label "Code execution and file creation". Skills require code execution, so members can't use any skill until both are on.

2. **Accept that this step is organization-wide.** Whether members can create and use skills is one of a handful of settings that sit above groups. It doesn't attach to the legal group alone.

3. **Decide who builds and who shares through roles.** A custom role's Create skills capability determines who can build skills. The role's sharing capabilities determine who can share them.

4. **Bundle the skill into a plugin.** A plugin packages skills with other components so that they install together.

5. **Assign the plugin to the legal group.** Distribution can attach to a group even though the create-and-use setting can't. A skill bundled into a plugin and assigned to a specific group is visible only to that group.

The result is that skills are enabled for the organization, building and sharing follow each member's role, and the contract reviewer appears only for legal.